Clicking the Claude icon in the Chrome toolbar puts the user straight into a task session, without first choosing "Cowork" or "Chat." This is how Claude Cowork behaves in the Claude in Chrome side panel, which offers no selector between the two modes. Any paid plan can use it. People on Enterprise plans depend on an owner turning on two things beforehand: Claude in Chrome and Cowork in the cloud.